During a half-day workshop, a florist's developer demonstrates a tool that writes gift-card messages with Claude in Microsoft Foundry. She pasted a token into her terminal at nine o'clock. After the lunch break, the same command returns `401 Unauthorized`.

A `401 Unauthorized` or `Invalid API key` response calls for checking the credential, and the check depends on which kind is in use:

- **API key:** verify that it is correct. It appears in the Foundry portal under **Build** > **Models**, on the deployment's **Details** tab.
- **Microsoft Entra ID access token:** verify that it is valid and unexpired. These tokens typically expire after 1 hour.

Her morning token is hours old, so she needs a new one. The Azure CLI command `az account get-access-token` obtains one. In Python, the client can take a token provider in place of a pasted value:

```python
from anthropic import AnthropicFoundry
from azure.identity import DefaultAzureCredential, get_bearer_token_provider

client = AnthropicFoundry(
    resource="example-resource",  # your resource name
    azure_ad_token_provider=get_bearer_token_provider(
        DefaultAzureCredential(), "https://ai.azure.com/.default"
    ),
)
```